The response to a failed Bundle request can reveal which kind of Claude Tag Bundle is involved. In the Claude Tag API, a beta limited to Claude Enterprise organizations, a `404` is what every request gets for a Bundle that Claude Tag manages for itself. A `400` carrying `bundle_attachment_not_supported` means the Bundle has an unsupported attachment, where deleting credentials is the one content change permitted. A `400` carrying `bundle_on_call` means the request tried to alter the contents of the on-call Bundle.